A backend developer lets an AI agent run shell commands on her Linux workstation. She has already limited which files and websites those commands can reach, and she now asks whether they could still open a local channel to another program on the same machine.

Anthropic Sandbox Runtime (srt), a tool that restricts processes at the OS level without a container, adds a layer for this on Linux. Unix domain sockets are used for local inter-process communication (IPC). srt uses seccomp BPF (Berkeley Packet Filter) to block their creation at the syscall level.

The filter intercepts the `socket()` syscall. When sandboxed code asks for an `AF_UNIX` socket, the call returns `EPERM` and no socket is created. Her agent's commands therefore cannot create new Unix domain sockets unless she explicitly allows them.